**Q: We run lots of subagents and workflows in Claude Code. How do I see which one made a given tool call? Half my workflow names just say "custom".**

Four attributes on the `claude_code.tool` span in Claude Code's OpenTelemetry traces (beta) cover this:

- `agent_id` identifies the subagent or teammate that ran the tool. The main session's spans don't have it.
- `parent_agent_id` identifies the agent that spawned that one. It's missing for the main session and for agents the main session spawned directly.
- `workflow.run_id`, which starts with `wf_`, identifies the Workflow tool run that spawned the agent. Agents not spawned by a workflow lack it.
- `workflow.name` is that workflow's name.

The `custom` value is deliberate: user-authored workflow names are replaced with it unless `OTEL_LOG_TOOL_DETAILS` is set.